# The system prompt flags of the Claude Code CLI

Claude Code ships with a default system prompt that carries tool guidance, safety instructions, and coding conventions. Five command-line flags customize it, and all five work in both interactive and non-interactive modes.

Four of them set the text. They vary along two lines: whether they replace or extend the default, and whether the text comes inline or from a file.

| | Inline text | From a file |
| :- | :- | :- |
| Replace the entire default | `--system-prompt` | `--system-prompt-file` |
| Append to the default | `--append-system-prompt` | `--append-system-prompt-file` |

These four can be combined. Pairing either append flag with either replacement flag swaps out the default prompt and still adds your appended text. From Claude Code v2.1.283, a flag may also be passed together with its own file form, such as `--append-system-prompt` with `--append-system-prompt-file`, and both are used.

The fifth flag, `--system-prompt-snapshot`, requires v2.1.257 or later and governs whether a conversation keeps the text it started with. Its default, `on`, reuses the prompt recorded on the conversation's first request wherever recording applies. The value `off` rebuilds the prompt on every request, which helps when you are revising `--append-system-prompt` text across `--continue` runs:

```bash
claude --append-system-prompt "Draft rules" --system-prompt-snapshot off
```

Two other Claude Code features cover needs that last longer than one invocation. Output styles hold persistent personas that you can switch between and share across a project. A CLAUDE.md file holds project conventions that Claude should always follow.